"The hotel list isn't there," Priya's sister texts. Priya had shared a Claude chat about their trip to Lisbon last week, then asked Claude for hotel suggestions yesterday in the same conversation. Her sister still sees only the older itinerary.

This is how a shared chat in Claude behaves. The link shows a snapshot of the messages sent before sharing, and later messages remain private by default. To bring the snapshot up to date, Priya unshares the chat and then shares it again. She opens the "Share" menu, clicks the visibility dropdown, and switches the chat from "Public" to "Private". After that she shares the chat once more. The updated snapshot includes any new messages, so everything she and Claude wrote since the first share becomes visible, not only the hotel list.